**Q: I'm doing the "Hand over one ongoing job" exercise in Claude Academy's Claude Tag course. When do I check in, and how do I know I've finished?**

A: The work is ongoing, and the first check comes after a few days. The handover counts as done when three things are true:

1. The ownership message (your note stating the goal, what Claude owns and which decisions it checks with you on) is posted in the channel.
2. Claude has acted on it once without being asked.
3. Claude has brought you one decision instead of making it.

Posting the message alone doesn't complete the exercise, since the other two conditions depend on what Claude does afterward.